**What status should my code expect right after creating a Claude Managed Agents session with the first prompt included?**

Expect `running`. In Claude Managed Agents (beta), `initial_events` is an optional array of events sent to the session at creation. Once it holds at least one event, the create call also starts the agent loop, and no further request is needed. The array takes up to 50 events, which are processed in order. A Python example:

```python
seeded_session = client.beta.sessions.create(
    agent=agent.id,
    environment_id=environment.id,
    initial_events=[
        {
            "type": "user.message",
            "content": [{"type": "text", "text": "Count the files in the working directory."}],
        },
    ],
)
```

An empty array doesn't count as seeding. It is equivalent to omitting the field, so work would then wait for a user event sent afterward.